A veterinary hospital group ends a trial in which Claude spoke in Slack only when staff called on it. To undo the trial, its developer blanks the participation setting everywhere and gets mixed results: some calls succeed and others fail.

The setting is `reply_mode` in the Claude Tag API (beta, Claude Enterprise organizations only), and what `null` does depends on where it lands. A workspace is left unchanged. So is a channel that stores no reply mode. A channel that already stores one refuses with `400`, because a reply mode can't be cleared. The trial channels are exactly the ones that fail.

Restoring Claude's default behavior means storing `automatic` with Update Slack Channel:

```json
{"settings": {"reply_mode": {"type": "automatic"}}}
```

Under `automatic`, Claude reads the channel and replies when it can help, though it can stop reading a quiet or busy channel on its own.